A tester on a film-subtitle review tool files a ticket: "Already logged in to Claude in another tab, but the payment setup made me log in again." The engineer searches the app's redirect code for a mistake.

The prompt alone doesn't point to one. The tool uses Linked billing, a beta on the Claude API through which a customer's Claude organization pays for an app's usage, and customers approve the link on Anthropic's page at `auth.claude.com`. That page normally uses the Claude account signed in to the browser, but it can also ask a signed-in person to sign in again.

The engineer can close the ticket as expected behavior and add a line to the setup guide telling post-production houses that a fresh sign-in request may appear.